`egressProxyPacUrl` gives Claude Desktop on 3P the URL of a proxy auto-config (PAC) file, and a failure to obtain that file leads to direct connections. The app goes direct if the PAC file can't be fetched. On macOS and Windows, Claude's VM receives a copy of the file at each start, and if that fails, the VM goes direct until its next start. An organization that finds this unacceptable should block direct connections.